`multiSelect` is a boolean field on each question object passed to the AskUserQuestion tool, which Claude Code slash commands use to prompt users with options. Anthropic's plugin-dev command-development skill explains that `multiSelect: true` allows the user to select multiple options, while `multiSelect: false` is for a single choice. The skill's authentication-method example uses the single-choice value:

```typescript
question: "Which authentication method should we use?",
header: "Auth method",
multiSelect: false,     // true for multiple selection
```